In `git.allowed_hostnames`, the list of Git hosts that a self-hosted Claude Managed Agents server permits, each entry also fixes a port. A bare hostname allows port 443. An entry that names a port, as `git.example.com:8443` does, allows that one port instead. When a repository URL points to a host that the list omits, the server answers with a `400`. The accompanying message states that the URL must be on `github.com`, and it says so even when other hosts are listed.